Hana maintains the developer tooling for a retail company and checks what each plugin adds to an engineer's setup and what it leaves behind. For the Champion Kit plugin for Claude Code, the list is short: it reads the repo and asks questions, and it adds no hooks and no MCP servers.

Some of its commands can read through tools the engineer already has, such as `git`, the `gh` CLI or their connectors. Those commands are written to ask first.

As for leftover files, exports go to a new temp folder outside the repo, so they don't land in the project tree. When a command is done, it deletes the files it made.